**Q: My request has no system prompt at all, yet the reply opens with a request to look at `/memories`. Where is that coming from?**

The Claude API supplies that instruction. Whenever the memory tool is in your request's `tools`, the API automatically adds a memory protocol to the system prompt, and you don't need to send it yourself. This entry is enough to trigger it:

```json
{"type": "memory_20250818", "name": "memory"}
```

The protocol begins `IMPORTANT: ALWAYS VIEW YOUR MEMORY DIRECTORY BEFORE DOING ANYTHING ELSE.` It tells Claude to use the `view` command to check for earlier progress, and to record status, progress and thoughts in memory while working. It also says to assume interruption: the context window might be reset at any moment, putting unrecorded progress at risk.